"Get Token Usage By Dimension" is an endpoint in the beta organization analytics part of the Claude API. A client calls it with the HTTP GET method on the following path:

```
GET /v1/organizations/analytics/usage
```

The response reports token usage across a date range. Those figures come back broken out by dimension, and the dimensions that apply to each usage row are the ones included in `group_by[]`.